To reach Yardi data and tools from inside Claude, the Claude marketplace offers a plugin whose listing promises access that is secure and happens in real time. That plugin is Yardi Virtuoso. The marketplace sums it up in a short tagline, "Real-time Yardi data & insights", and the claims of security and real-time access are the listing's own description of the product.